**Q: I need to approve the plan, and I don't want the tool rewriting anything in it. As I understand it, signing through the code-modernization pane only touches the approval part. Correct?**

A: Correct. The sign-off dialog in the code-modernization plugin's live pane fills in the approval block of the brief and changes nothing else in the file. You open the dialog with the **sign the brief** button or with this command:

```
/modernize-sign [name, role]
```

The approval block records three things: who approved, when, and whether the approval covers Phase 1 or the full plan. The **sign the brief** button is shown in the pane while the brief is unsigned.